An upgrade checklist for an HVAC troubleshooting assistant has one open line: how much of the team's history-handling knowledge from Claude Fable 5.1 survives a move to Claude Fable 5.2? The app occasionally rewrites a technician's earlier equipment notes mid-conversation.

Nearly all of it survives. The relevant feature is the preserved-thinking prefix check on the Claude API, which confirms that nothing before a replayed `thinking` block has changed. Claude Fable 5.2 and Claude Mythos 5.2 apply the same rules as Claude Fable 5.1, with a single difference that concerns requests where `prefix_mismatch_behavior` is unset. On Claude Fable 5.1, an edited history might produce a 400, but it is not certain. On both 5.2 models it always does, on every account.

A clean run on Claude Fable 5.1 therefore proves little. The team should stop rewriting the notes or set `prefix_mismatch_behavior` to `"drop_block"`.